A graduate student is leaving the lab for a month and does not want to pay for an idle coding agent, yet she needs its files when she returns. Her setup comes from Anthropic's riv2025-long-horizon-coding-agent-demo repository, an archived AWS re:Invent 2025 demo whose CDK stack runs an always-on ECS service with `desiredCount: 1`. The infrastructure README offers a temporary cleanup for this case: scale the service down to zero, which stops spending on compute and keeps the data.

```bash
# Scale down to 0 (stop spending on compute)
aws ecs update-service \
  --cluster <ClusterName> \
  --service <ServiceName> \
  --desired-count 0
```

She fills in the cluster and service names, which CDK outputs after deployment as `EcsClusterName` and `EcsServiceName`. The README's full cleanup is a different procedure that deletes all data.